**Cancel a Message Batch on Google Cloud (Anthropic managed)**

For Google Cloud (Anthropic managed), the beta Cancel a Message Batch endpoint is served from `claude.googleapis.com`, and curl authenticates with an access token printed by gcloud:

```bash
curl https://claude.googleapis.com/v1/projects/$ANTHROPIC_GOOGLE_CLOUD_PROJECT/locations/global/workspaces/$ANTHROPIC_GOOGLE_CLOUD_WORKSPACE_ID/invoke/v1/messages/batches/$MESSAGE_BATCH_ID/cancel \
    -X POST \
    -H 'Content-Length: 0' \
    -H 'anthropic-version: 2026-10-21' \
    -H "Authorization: Bearer $(gcloud auth application-default print-access-token)"
```

The URL names the project, the location `global` and the workspace ID, then adds `/invoke` ahead of the path `/v1/messages/batches/$MESSAGE_BATCH_ID/cancel`. The POST has no body.